After moving a warehouse stock assistant from `client.Messages` to `client.Beta.Messages`, a C# developer changed only the `using` line. The request object still resolves, but the loop that reads Claude's reply declares each item as `ContentBlock`, which is the wrong type for a beta reply.

Naming in the `Anthropic.Models.Beta.Messages` namespace of the Anthropic C# SDK (13.1.0) is mixed. `MessageCreateParams` has no prefix, while message and block types have one: `BetaUserMessageParam`, `BetaMessage`, `BetaToolUseBlock` and all block param types, which are the blocks sent in requests. The namespace also has an unprefixed helper union called `ContentBlock`, yet the blocks of a beta response are `BetaContentBlock`.

```csharp
BetaMessage resp = await client.Beta.Messages.Create(betaParams);
foreach (BetaContentBlock block in resp.Content)
{
    if (block.TryPickToolUse(out BetaToolUseBlock? tu))
    {
        // handle the stock lookup
    }
}
```